**Why can a workspace-restricted developer see organization costs?**

A developer's IAM policy on Claude Platform on AWS may name just one workspace ARN and omit `ListAccountCost`, yet that developer can still find cost for the full organization after signing in to the Claude Console. Usage and rate limits are visible the same way, under the Developer role or the Admin role. The cause is that certain pages bypass IAM action checks, and that a Claude Console session covers the whole organization.